**Q: Total beginner here. I have image.png on disk and want to ask Claude about it from Python on Amazon Bedrock. What does the code look like?**

Read the file as bytes, then put those bytes in an image part next to a text part in the user message:

```python
with open("image.png", "rb") as f:
    image_bytes = f.read()

add_user_message(messages, [
    {
        "image": {
            "format": "png",
            "source": {"bytes": image_bytes}
        }
    },
    {"text": "What do you see in this image?"}
])
```

The `"rb"` mode opens the file in binary, which gives you the raw bytes. Inside the image part, `format` is `"png"` for this file, and `source` holds the data under `bytes`. The text part carries your question. `add_user_message` is the helper used in Claude Academy's "Claude with Amazon Bedrock" course to add these parts to the `messages` list as a user message.